**Q: My team already has a review process that works fine. What problem was Anthropic trying to solve when it built Claude Ship?**

Anthropic's explanation starts with how code is now written. Having a person approve every change is easy to sustain when people write every line, the company said, but many developers now build with agents. On Anthropic's own Claude Code team, Claude writes most of the code, and the team wanted everything that happens after the pull request to move that fast too. Claude Ship, which reviews pull requests, fixes them, and decides what can merge under a team's policies, was the result. Anthropic stated its goal for the product as "ship code as fast as teams write it."